**Is a typo in the user profile ID treated the same as leaving it off?**

No, the Claude API handles them very differently. A request with no user profile ID isn't attributed to any end customer. A request whose ID is malformed or unrecognized is rejected with a `400`. One exception applies to the first case: a workspace with a user profile attached rejects inference requests that carry no ID.

Changing the ID is a third situation. If a conversation switches to or from a `passthrough` ID partway through, it can lose its earlier thinking blocks. A `passthrough` profile represents a company that buys API access from you, so keep sending that same ID on every request in the conversation.